**When the toolbox outweighs the question**

A sales copilot on the Claude API can reach a CRM, a calendar, a quoting system and a mail service through MCP servers. A rep types "move my 3 pm call", and the request spends far more input tokens on tool definitions than on the conversation.

Tool search addresses this. Declare the tools up front, mark the rarely used ones with `defer_loading`, and their definitions load only when needed. The calendar tools that reps use constantly can stay loaded, while quote-revision tools wait until a task calls for them.

Size decides whether it pays. The break-even is roughly 10K tokens of tool schemas, a level MCP servers reach fast. Below it, the search step is pure overhead, so a copilot with five compact tools should leave them as they are. Check the result against an eval, since deferred context can cost discovery turns.